The backend lead for a language-tutoring app likes to decide configuration before opening any dashboard. He is about to set up the credential that lets the app call Claude, and he wants to know which questions he will have to answer.

Creating a Developer API key (the secret that lets code call the Claude API) in the Claude Console asks for a name and three settings:

- **Expires:** how long the key lasts. This can't be changed later.
- **Linked account:** who the key acts as. The options are your own name, a service account (organization admins only), or **Not linked**.
- **Scope:** the workspace the key works in, or **Organization** when it needs several workspaces.

His preparation therefore comes down to how long, as whom, and where. With those answers he clicks **Create key** on the API keys page and fills in the dialog.